**Worked example: mapping a Zoom Contact Center review tool to classic OAuth scopes**

Suppose a developer plans a tool that shows message history, attachments, contact details and dispositions from Zoom Contact Center on one screen. Each API has to be matched to a classic OAuth scope, a named permission that Zoom associates with a list of APIs. The Zoom plugin for Claude in anthropics/knowledge-work-plugins records those lists in its oauth skill.

1. **Message history.** List message history, List email message history and List work item message history all sit under `contact_center_messaging:read:admin`.
2. **Attachments.** Get an engagement's attachments is the single API of `contact_center_attachment:read:admin`, described as "View your contact center attachment information".
3. **Contact details.** `contact_center_contact:read:admin` views address book information. Its APIs get and list address books, address book units, address book contacts and custom fields.
4. **Dispositions.** Get a disposition, List dispositions, Get a disposition set and List disposition sets are the four APIs of `contact_center_disposition:read:admin`.

The viewing tool therefore maps to four scopes:

```
contact_center_messaging:read:admin
contact_center_attachment:read:admin
contact_center_contact:read:admin
contact_center_disposition:read:admin
```

Now suppose the developer adds two features, a reply box and an editor for contacts. Send a message is listed under a separate scope, `contact_center_messaging:write:admin`, where it is the only API. Update an address book contact is listed under `contact_center_contact:write:admin`, whose twelve APIs create, update and delete address books, units, contacts and custom fields. Those two write scopes join the four above.